**SDK-based automatic context compaction in a seven-step ticket workflow**

SDK-based automatic context compaction (`compaction_control` in the Anthropic Python SDK, 0.74.1 or later) summarizes and clears an agent's history so that a long task can continue. In the November 24, 2025 Claude Cookbook demo, it let the agent finish all 5 support tickets without hitting context limits. Every ticket went through 7 steps:

1. fetch
2. classify
3. research
4. prioritize
5. route
6. draft
7. complete

For Opus 4.6, the tutorial's recommendation was server-side compaction.